If one credential has to span user lists, organization settings and metadata, projects, files, chats, and sessions from apps such as Claude Code and Cowork, the organization must first belong to a Claude Enterprise tenant. Organizations outside such a tenant cannot provision the key type that does this. That key type is the Compliance Access Key, and the gap in its Compliance API coverage is parts of the Safety Cases API.